**I'm trying out Claude's browser use tool and planned to hook it up to the everyday browser on my laptop, saved logins and all. Any reason not to?**

Yes, avoid that setup. Run both the browser and your executor (the code that carries out Claude's tool calls) in a dedicated container or virtual machine with minimal privileges. Give the browser a fresh profile that holds no credentials, and deny the environment access to sensitive filesystems and internal networks.

The reason is that the `browser_toolset_20260801` toolset has Claude act on open-web content, where a page may hold text meant to manipulate it. An everyday profile would put your saved credentials within reach. If you run other tools alongside the browser, isolate each of them in the same way.